An associate has a stack of matter files nobody has screened for privilege: court filings, regulator letters and internal emails together. He wants to know which timeline entries will be marked as safe.

Before extracting, the `/chronology` skill in Anthropic's litigation-legal plugin has the user pick a privilege posture. Only under B-mixed, for sources that are mixed or not yet screened, does each entry receive one of three flags: `priv: ok`, `priv: flag` or `priv: review`. The governing rule is "never silently decide a subjective privilege test isn't met." `priv: ok` is reserved for confidently non-privileged material with no plausible privilege theory, such as filings, regulatory correspondence, public documents and counterparty communications without the client's counsel. His court filings and regulator letters fit that description; internal emails with any plausible privilege theory do not.